Real-time blockchain data from 60+ networks can reach Claude through a decentralized gateway run on Pocket Network's infrastructure. The gateway speaks RPC, short for remote procedure call, and serves live lookups of items such as balances, transactions and blocks. The Claude marketplace lists the plugin that makes this connection under the name BlockchainQuery, with the summary "Free blockchain data access across 60+ networks."